**The Helium 10 plugin for Claude: intended users, listing tools and inventory tools**

The Claude marketplace listing for Helium 10 describes both an audience and a way of working. The audience, in the listing's account, is active brands that hold real account data across three areas, which it names Research, Ads, and Commerce. The way of working is stated as an invitation: "Make Helium 10 a native part of your Claude workflows without switching between dashboards or exporting a single file."

What the plugin offers is itemized as a list of named tools. Seven of them concern listings, competitors, profiles and stock.

Three tools mention listings. `compare_listings` is named for comparison, `get_listing_details` for the details of a listing, and `get_listing_score` for its score. Beside them stand two tools with a different subject: `get_competitor_overview`, whose name refers to a competitor, and `get_brand_seller_profiles`, whose name refers to brand and seller profiles. These five make up the plugin's listing, competitor and profile tools.

Inventory is the subject of the other two. One is `get_fba_inventory_health_status` and the other is `get_inventory_values`. Only the first has `fba` in its name, and the two names point to different measures, health status in one case and values in the other.

Among these seven names, six start with `get_`. The exception is `compare_listings`.